More developers, not fewer, is the outcome that Anshul Ramachandran expects from AI, with those developers partnering with AI to build bigger things faster. His forecast matches the outlook of his company, Windsurf, which sees AI as amplifying developers instead of replacing them and believes software development will expand. Anthropic's customer case study on Windsurf's use of Claude records both the prediction and the vision.